Keeping inference in the United States on the Claude API costs 1.1 times the standard rate for Claude 4.6 and later models. No token type is exempt: cache reads and cache writes from prompt caching are marked up along with input and output. For Claude Haiku 5.5, the markup also lands on the higher tier charged for prompts above 100,000 tokens. A developer opts in by sending `inference_geo: "us"`. Leaving the parameter at its default gives global routing at standard prices.